Only an existing Maintainer or Core Maintainer can sponsor a candidate for Maintainer in the Model Context Protocol (MCP) project, and sponsorship alone is not enough, because approval by Core Maintainers is also required. The nomination gives the nominee's GitHub handle and ties the role to a scope, meaning a specific area. These fields belong to the Maintainer Nomination Checklist of SEP-2148, the MCP Contributor Ladder created on 2026-01-15.